**`ZoomWebSocketClient`: the Zoom plugin's complete example**

`ZoomWebSocketClient` is the JavaScript class that serves as the complete example in the WebSocket connection reference of the partner-built Zoom plugin, in Anthropic's knowledge-work-plugins repository. It depends on two packages, `ws` and `axios`. Its constructor takes a config object with four values, `accountId`, `clientId`, `clientSecret` and `subscriptionId`, which the example reads from environment variables.

```javascript
const WebSocket = require('ws');
const axios = require('axios');

const client = new ZoomWebSocketClient({
  accountId: process.env.ZOOM_ACCOUNT_ID,
  clientId: process.env.ZOOM_CLIENT_ID,
  clientSecret: process.env.ZOOM_CLIENT_SECRET,
  subscriptionId: process.env.ZOOM_SUBSCRIPTION_ID
});
```